An event planner is assembling a budget spreadsheet and a sponsor presentation. The vendor quotes are in her email and the venue documents are in shared cloud storage, so she keeps jumping between windows to fetch what she needs.

The fix that Anthropic covers in its on-demand webinar "Best Practices: Claude for Excel and Claude for PowerPoint" is connectors, which link Claude to tools a person already uses. Anthropic lists connectors for Google Drive, Gmail and dozens of other enterprise tools. With them, users can bring live data and context directly into their decks and spreadsheets without switching between apps. If the planner's quotes are in Gmail and her documents are in Google Drive, both are among the named connectors. Connecting Claude to existing tools is one of four topics in the session, alongside file setup, prompting with intent and working across Excel and PowerPoint.